Web search and Claude in Chrome, which lets Claude open websites in a member's own Chrome browser, each have their own off switch for Cowork owners. Web search is turned off in **Organization settings > Capabilities**, and Claude in Chrome is turned off in **Organization settings**. The separate switches matter because the organization's network egress permissions don't restrict either feature. This applies to Claude Team and Enterprise plans where Chat and Cowork are separate options.